**Getting a string from Claude's reply even when it has no text block**

The `content` of a Claude Messages API response is a list of typed blocks, and there may be no text block among them. A Python function that must always return a string can filter on `block.type == "text"`, take only the first match, and default to an empty string. Python's built-in `next`, given a generator and a default value, does this in one line.

```python
def first_text(response):
    return next((block.text for block in response.content if block.type == "text"), "")
```